**How does a Managed Agent remember things from one session to the next?**

I want notes from Monday's session to be available in Tuesday's. Is there something built in for that, and is there a cap on how many I can attach?

**Answer:** Use a memory store. In Claude Managed Agents (beta), a session can have resources attached, and a resource of `type: "memory_store"` provides persistent cross-session memory. It sits alongside the other two resource kinds, files and GitHub repositories.

The limit is 8 memory stores per session. That is a different figure from the one for file resources, which max out at 999 per session. If your environment is `self_hosted`, meaning tools execute in your own infrastructure, be aware that memory stores behave differently there than in a cloud environment.